**Once a company has yearly modernization budgets, I assume it picks systems by business value. Does Anthropic's code modernization playbook agree?**

No, not for the level where those budgets first appear. The Planned level, second in the example maturity model in Anthropic's code modernization playbook, has annual projects aimed at specific systems, and teams do set budgets and timelines for them. The playbook says, however, that the choice of systems at this level reflects politics over business value. It also describes the efforts as siloed, with the result that each project "reinvents the wheel."